A freelance web developer named Tobias inherited a Node.js booking assistant from a previous contractor. Its dependency list includes `@anthropic-ai/claude-code`, but a tutorial he found installs a package with a different name. He can't tell which one his project should use.

The tutorial has the current name. When the Claude Code SDK was renamed to the Claude Agent SDK, its TypeScript/JavaScript package changed from `@anthropic-ai/claude-code` to `@anthropic-ai/claude-agent-sdk`. To migrate, Tobias swaps the packages:

```bash
npm uninstall @anthropic-ai/claude-code
npm install @anthropic-ai/claude-agent-sdk
```

He then points every import at `@anthropic-ai/claude-agent-sdk`. The new name isn't the only difference. Claude Agent SDK v0.1.0 introduced breaking changes for people coming from the Claude Code SDK, including a minimal system prompt by default, so he reviews those before shipping.